At a game studio, Tomás has been emailing the team a list of Claude Code add-ons that he'd rather they didn't run. Nobody reads the list, and he has no way to enforce it.

Claude Code's managed settings are the tool for this. The add-ons that worry him are mods: plugins that execute code inside Claude Code with the installing user's permissions, with no sandbox. Through managed settings, an administrator decides three things: whether mods run on users' machines at all, which mods run, and the order they run in. Tomás can deploy those settings as a file, through MDM, or from the claude.ai admin console. If he needs finer rules than on or off, the studio can also install a mod of its own that watches what other mods do or refuses it.